Every slow tool on Amara's MCP server for lab data has grown extra arguments for a job identifier and a retention time. The inputs that describe the actual analysis are now mixed with bookkeeping, and new contributors confuse the two.

SEP-1686 (Tasks), the Model Context Protocol proposal created 2025-10-20, draws the line she is missing. It places task information, such as the task ID and the `keepAlive` duration, in `_meta` rather than in dedicated request parameters. Request parameters express "what to execute", and task metadata expresses "how to track execution", a boundary that makes the protocol easier for implementers to reason about. Following this design, Amara leaves only analysis inputs in her tools' parameters and reads tracking details from `_meta`.

The proposal is a historical record of the experimental tasks feature in the `2025-11-25` specification; the draft specification moves tasks into the `io.modelcontextprotocol/tasks` extension.